`resources/directory/read`, from SEP-2640 (the Model Context Protocol Skills Extension, Final, created 2026-04-23), takes a directory's URI in `params.uri`. It is available only on servers that declare `directoryRead: true`.

```json
{
  "jsonrpc": "2.0",
  "id": 7,
  "method": "resources/directory/read",
  "params": {
    "uri": "skill://pdf-processing/templates"
  }
}
```

The result contains `"resultType": "complete"` and a `resources` array. Its items are the same `Resource` objects that `resources/list` returns, for example `{"uri":"skill://pdf-processing/templates/invoice.md","name":"invoice.md","mimeType":"text/markdown"}`.